**Cloning github.com repositories without customer-managed git auth**

For repositories hosted on github.com, a Claude Code self-hosted runner (public beta for Team and Enterprise plans) can clone through the Anthropic git proxy in place of git authentication that you manage. This mode takes priority over the git URL rewrite flags. It needs Claude Code v2.1.267 or later, and startup is refused if the runner isn't at `--capacity 1` or if git is older than 2.32. The proxy isn't used by default. Enable it by setting `CLAUDE_RUNNER_USE_GIT_PROXY=1` or by passing `--use-anthropic-git-proxy`.